**Upgrading a model pair while old threads are still open**

Producers using a podcast-editing assistant return to the same episode thread for weeks. The assistant uses the advisor tool (beta), in which an executor model consults an advisor model, and the developer plans to move the executor to Claude Fable 5.2.

The same change must set `model` in the advisor tool definition to `claude-fable-5-2` or `claude-mythos-5-2`, and it belongs in new conversations. That field is part of `tools`, which the API's prefix check covers: the check tests whether anything before a thinking block has changed. Resending earlier thinking blocks after the edit returns a 400 error. A Claude Mythos 5.2 executor follows the same rules.

For threads that must continue, send the `thinking-binding-controls-2026-08-01` beta header and drop the affected blocks:

```json
{
  "thinking": {
    "type": "adaptive",
    "block_binding": {"prefix_mismatch_behavior": "drop_block"}
  }
}
```

Use this as a stopgap, since dropping blocks can raise output tokens.